The user auth-code exchange is the second copy/paste validation command in the OAuth 5-Minute Preflight Runbook of the partner-built Zoom plugin for Claude. It POSTs to `https://zoom.us/oauth/token` using Basic auth built from the base64-encoded client ID and secret. The form-urlencoded body carries the `authorization_code` grant type, the auth code and the redirect URI.

```bash
curl -X POST "https://zoom.us/oauth/token" \
  -H "Authorization: Basic $(printf '%s:%s' "$ZOOM_CLIENT_ID" "$ZOOM_CLIENT_SECRET" | base64)" \
  -H "Content-Type: application/x-www-form-urlencoded" \
  -d "grant_type=authorization_code&code=$ZOOM_AUTH_CODE&redirect_uri=$ZOOM_REDIRECT_URI"
```